A new quoting clerk asks for a price on a job, but the plant skipped the labor figure during setup and nobody has entered one since. He wonders whether the quote will be filled in anyway.

It will not be. When a rate is not set anywhere, the Claude for Manufacturing plugin tells the skill to block the line. The skill names the missing rate, says which lines it blocks, and names both ways to set it. For labor, those are saying *"update our labour rate"* to record it on the plant's rates page, or setting the environment variable `MFG_LABOR_RATE`.

The rate is asked for once. On a yes, it is saved to the rates page and never asked again, so the clerk does not face the same question on the next quote.